# Lecture notes: four keys under `web_tools`

A self-hosted Claude Managed Agents server controls its two web tools, `web_search` and `web_fetch`, from the `web_tools` block of its YAML settings file. Edits to that block must be applied.

**Key 1, the explicit switch.**

```yaml
web_tools:
  enabled: true
```

**Keys 2 to 4, the limits.** These are `web_tools.allowed_domains`, `web_tools.blocked_domains` and `web_tools.max_content_tokens`. All of them act on every agent on the server, and adding any one enables the web tools without key 1. Whichever route turns the tools on, session text may then go out in queries to the inference provider's search service and in URLs to the sites being fetched.

**Reading an allowlist.** Each entry in `web_tools.allowed_domains` stands for the domain plus its subdomains. With `example.net` listed, agents may read `help.example.net`, but not a site on a domain missing from the list. An allowlist rules out using `web_tools.blocked_domains` alongside it.

**Reading the token cap.** `web_tools.max_content_tokens` applies page by page: it sets the number of tokens of each fetched page that the model reads.

**What no domain list changes.** Every search query is still delivered to the search service. Sandbox network rules don't close that gap either, because searches and fetches are run by the inference provider and never inside a sandbox.

**Check your understanding.** An operator adds only `web_tools.max_content_tokens` and applies it. Are web tools on? Yes: adding that limit is enough to enable them.